**My frontend only listens to `.on("text")`, so users only receive Claude's text when I relay with `toReadableStream()`. Correct?**

Not correct. In the Claude TypeScript SDK, a server that returns `new Response(stream.toReadableStream())` forwards every event in the stream, including thinking and tool calls. The `.on("text")` listener on the browser's `MessageStream` picks out the text deltas to display, but the other events have still been sent to the browser.

If users shouldn't see thinking or tool calls, filter on the server and send only the text. While iterating the stream there, the text is in `event.delta.text` on events where `event.type` is `content_block_delta` and `event.delta.type` is `text_delta`. Use the full relay when the browser may receive everything.